Amara changed one group's Claude Code policy on Monday. Her manager now asks how many people have the new settings, and whether one contractor in particular is on a recent version.

With **Report desktop usage to this organization** turned on, the Enterprise Admin Console answers both questions. The Claude Code page shows how many members have downloaded the settings since the last saved change to the console settings, and a change to any group's policy counts as such a change. The Team table on the Desktop usage page lists the Claude Code version and time of each member's last download, within the period Amara chooses on that page.

A download shows only that Claude Code received the settings. It doesn't confirm that hooks run, so Amara checks hooks on each computer separately.